Each night Rafael takes the refund action on his shop's server offline for maintenance, and connected AI assistants keep offering it to customers. He needs a way to tell them that the menu of actions has changed.

The Model Context Protocol (MCP), version 2026-07-28, handles this with a tool list notification. Once an MCP client has opened a stream with `subscriptions/listen` and the MCP server has acknowledged it, the server delivers `notifications/tools/list_changed` on that stream when its available tools change. Typical triggers are new functionality becoming available, existing tools being modified, or tools becoming temporarily unavailable, as in Rafael's case.

```json
{
  "jsonrpc": "2.0",
  "method": "notifications/tools/list_changed",
  "params": {
    "_meta": {
      "io.modelcontextprotocol/subscriptionId": 4
    }
  }
}
```

His server must declare `"listChanged": true` in its tools capability, and only clients that requested `"toolsListChanged": true` receive the message. Delivery is best effort.